**Worked Example: From Organization to Invoice with the PlanetScale Connector**

Suppose a developer has added the PlanetScale connector to Claude from its Claude marketplace listing, claude.com/marketplace/plugins/planetscale-connector. The connector supplies authenticated access to the developer's Postgres and MySQL databases. The developer wants to look at one database and then check a bill. One possible path through the connector's tools runs as follows.

1. **Find the organization.** `planetscale_list_organizations` lists the organizations, and `planetscale_get_organization` retrieves the one of interest.
2. **Find the database.** `planetscale_list_databases` shows the databases, while `planetscale_get_database` fetches a single one.
3. **Pick a branch.** Branches are listed by `planetscale_list_branches`, and one branch is retrieved with `planetscale_get_branch`.
4. **Look at the schema.** The branch's schema comes from `planetscale_get_branch_schema`.
5. **Run a query.** A question that only reads data fits `planetscale_execute_read_query`. A change to the data calls for a different tool, `planetscale_execute_write_query`, since the connector keeps read and write queries apart.
6. **Check the bill.** Invoices are listed with `planetscale_list_invoices`, and an invoice's line items are fetched with `planetscale_get_invoice_line_items`.

If the developer next asks about regions or cluster sizes, two more tools apply. `planetscale_list_regions_for_organization` lists an organization's regions, and `planetscale_list_cluster_size_skus` lists the cluster size SKUs.